# Questions about making a Claude plugin and getting it to others

**What is being made?**
A Claude plugin is a package of skills, MCP connectors, commands and agents that someone adds to Claude as one unit.

**Do I have to write the files by hand?**
No. **Add** on the plugins page (claude.ai/customize/plugins) offers **Create with Claude**, which starts a conversation where Claude builds the plugin with you. To write the files yourself, choose **Create a plugin**, which opens an editor. You can also build a plugin as a folder that other people install.

**How do I give it to a few coworkers?**
Share it with specific people. This option is available on Team and Enterprise plans.

**What do those coworkers see?**
The plugin appears in their list of plugins and remains there as long as you keep sharing it. Whether it's active on arrival varies: some shares come turned on, and others stay off until the recipient opens the plugin and turns it on.

**Can it go to my organization instead of named people?**
Yes. Team and Enterprise plans also let you publish a plugin you created to your organization.

**How does it reach people outside my organization?**
Submit it to Anthropic's directory. Once the plugin is published there, it can be found and added by people on Free, Pro, Max, Ultra, Team, and Enterprise plans. Every version listed in the directory gets automated validation and a security scan.

**Which route fits which audience?**
Sharing suits named members of your organization, publishing suits the organization, and the directory suits people across all six plans.